**Custom fields in Claude for Manufacturing**

Claude for Manufacturing's shared file `absent-is-not-zero.md` notes that customers add their own fields to their systems and that a missing one is not a failure. It singles out NetSuite as heavily customised per account. Skills in the Anthropic plugin are told never to hard-fail on a custom field that is not present, and instead to fall back and report what could not be read.